**Decision guide: which telemetry destination workspace endpoint to call**

The Claude API's organization endpoints give each telemetry destination a workspace list and three operations for managing it under `/v1/organizations/telemetry_destinations/{destination_id}/workspaces`. Those operations are listing the workspaces, adding one workspace and removing one workspace. Two questions settle which one fits a task.

**Does the task change the list?** If it only needs to see which workspaces are on the list, the listing operation is the one to use, and its path ends at `/workspaces`. If the task changes the list, the path continues with `/{workspace_id}`, which names the workspace concerned.

**Is the workspace coming off the list or going onto it?**

- When a workspace should come off, call Remove a Telemetry Destination Workspace. It uses the `DELETE` method and removes one workspace from the destination's workspace list.

```
DELETE /v1/organizations/telemetry_destinations/{destination_id}/workspaces/{workspace_id}
```

- When a workspace should go on, call Add a Telemetry Destination Workspace. It uses the `POST` method and adds one workspace to the destination's workspace list.

```
POST /v1/organizations/telemetry_destinations/{destination_id}/workspaces/{workspace_id}
```

Both of these endpoints work on a single workspace, identified in the path next to the destination's own identifier, `{destination_id}`. A task that removes two workspaces from a destination's list therefore maps to two `DELETE` requests, each with its own `{workspace_id}`.